Tomás maintains an open-source library and has been leaving his laptop open on the kitchen table overnight so that a repeating Claude Code task can keep going. He would rather shut the lid and still have the work done by morning.

The `/schedule` command in Claude Code solves this. Jobs created with `/schedule` run in the cloud, so they keep working even when the laptop is closed. That is the difference from `/loop`, which schedules a recurring task locally on his own machine for up to 3 days at a time. Tomás types `/schedule` followed by a description of the job he wants.

One condition applies: scheduled cloud jobs are off by default and may be disabled by an organization's policy. If the command returns "not available", the administrator has likely not enabled it for that workspace.